At what moment did Anthropic preserve a given message? On a `cmek_preserve` event from Claude Platform's Access Transparency, the answer is in `accessed_at`, the same field that dates a human view on an `anthropic_access` event. A different question, when Anthropic made the record, is answered by `created_at`; the record normally reaches the Compliance API feed soon after that time, with a possible delay of up to 2 business days. The preservation excerpt below carries both timestamps:

```json
{
  "type": "cmek_preserve",
  "created_at": "2026-07-02T09:41:53.204118Z",
  "accessed_at": "2026-07-02T09:41:50.118764Z"
}
```